**Five lookups: five results in context, or one output?**

Imagine a Claude API task that needs five price lookups. In one arrangement, all five responses land in Claude's context, one after each call; this is standard tool use. In the other, the five responses are handed to code executing in the code execution container, and Claude receives nothing but what that code finally outputs, perhaps the lowest price. The arrangement that routes results to the script is programmatic tool calling.